**Q: We're setting up Claude Enterprise next month. I assumed it's just admins and regular users. Is there more to the role structure than that?**

There are four permission levels, not two. Every member of a Claude Enterprise organization holds one of these roles: Primary Owner, Owner, Admin, or User. The role sets that member's baseline permissions. On Enterprise plans you can also go further than the four built-in levels: custom roles assigned to groups control feature access group by group. So the Primary Owner, Owner, Admin, and User roles give each person a starting point, and custom roles let you vary which features different groups get.